The Analytics APIs report on one of two subjects: use of Claude Code, or how people use Claude in Claude Enterprise. A Claude Enterprise organization is the kind set up for using Claude apps such as claude.ai. These APIs belong to the set that administrators call from code, so a program gets a credential first and then requests its report.